**I figured that once an MCP tunnel is up, Anthropic keeps it secure and renews the certs. Is anything left for my team?**

Quite a lot stays with you, certificate renewal included. MCP tunnels on Claude Platform (research preview) link a workspace to private Model Context Protocol (MCP) servers, and your organization is responsible for these tasks:

- Secure the tunnel tokens and TLS private keys.
- Manage the server certificate and renew it before it expires.
- Configure OAuth on each MCP server.
- Restrict network access for the MCP servers and for the proxy, the routing component in your network.
- Follow the deployment guidance.
- Notify Anthropic if you suspect a breach.

Your organization also answers for all content and traffic passing through the tunnel, and for complying with applicable third-party acceptable-use policies, Cloudflare's among them.